Four headers accompany the example request that adds a credential (a secret for an outside service) to a Claude Tag Bundle. The JSON body is declared with `Content-Type: application/json`, and the API key travels in `Authorization: Bearer $ANTHROPIC_API_KEY`. The version header is `anthropic-version: 2026-10-21`, and the beta header is `anthropic-beta: experimental-claude-tag-2026-10-21`. The request goes to the beta Create Bundle Credential endpoint.